Between writing code and checking how his tests on real users are going, a mobile game developer keeps leaving his editor. He would like to switch features on or off, start side-by-side comparisons and read the outcomes from the assistant that already helps him code.

If his studio uses GrowthBook, an open source feature flagging and experimentation platform, the GrowthBook MCP Server covers this. Listed in the Claude marketplace as the Growthbook plugin, it enables AI assistants to interact with GrowthBook. Its description names four kinds of work: creating feature flags, setting up A/B tests, analyzing experiment results and managing the experimentation workflow. All four can be done directly from an AI coding assistant, which is the place where the developer already spends his day. He adds the plugin to Claude and asks for the flag or test he needs.